**An event for a credential that isn't in the Bundle**

The Activity Feed might report that a credential or domain entry was added to a Claude Tag Bundle while the Bundle itself shows no such item. A known cause in the beta Claude Tag API (for Claude Enterprise organizations) is a request that failed partway: events for credentials and domain entries can be recorded with nothing stored when the response was `503`. The Bundle's credential list and domain entries settle the question of what was saved.